Approval pop-ups in a florist's ordering assistant appear for the shop's own "place wholesale order" function, yet the agent sits paused whenever a built-in tool or a supplier's MCP server tool wants sign-off.

In Claude Managed Agents, a tool request arrives as `agent.custom_tool_use` (the developer's function), `agent.tool_use` (built-in) or `agent.mcp_tool_use` (MCP). The Python reference custom tool loop (beta namespace, Python 3.11+, `anthropic` 2.19.0+) tracks all three and checks for `ask` before looking at the type:

```python
state = states.get(call.id, call.evaluated_permission)
if state == "ask":
    return confirm
if call.type != "agent.custom_tool_use" or state in ("deny", "closed"):
    return None
if state == "allow":
    return run
```

Here `states` holds what the session's events say about each call. `confirm` sends `user.tool_confirmation` with the call's ID in `tool_use_id`, whichever of the three types asked. `run` executes the tool locally, which happens only for an `agent.custom_tool_use` call whose state is `allow`.